**When an identity provider accepts only `localhost`**

Some identity providers allow nothing but `localhost` in a registered redirect URI, while Claude Desktop's default is `127.0.0.1`. So that such organizations could finish browser sign-in, v2.110.0 of 2026-09-15 gave third-party (3P) deployments a new option and left the default as it was. The option is available on `inferenceVertexWorkforceOidc` for Vertex workforce sign-in, `inferenceGatewayOidc` for interactive gateway sign-in, and `bootstrapOidc`, under the name `redirectHost`.